Things can go wrong at two moments in a real estate portal's test agent: a tool call may arrive without a usable package name, or a background run may crash midway. A loop for async tools on the Claude Messages API reports both with a `tool_result` block that has `"status": "failed"`. When the required input is absent or isn't a string, the Python loop answers immediately and starts no work:

```python
package = tool_input.get("package")
if not isinstance(package, str):
    return {
        "type": "tool_result",
        "tool_use_id": tool_use_id,
        "content": "Missing input: package",
        "status": "failed",
    }
```

When the background work raises an error later, `content` holds the exception's type and message:

```python
{
    "type": "tool_result",
    "tool_use_id": tool_use_id,
    "content": f"{package}: {type(error).__name__}: {error}",
    "status": "failed",
}
```

Async tools require a model that supports them.